**Finish without terms**

**Finish without terms** is the Verification Portal button for a Claude Platform company that wants only the data retention exemption, which lets eligible **Internal use** organizations with Legacy zero data retention use supported Covered Models (models that require data retention). Click it when the portal shows the Enterprise Frontier Safeguards (EFS, beta) terms. If it's absent, click **Cancel**. Either button keeps the use that was marked, and neither one creates a new organization. The terms can still be accepted later.